**A billing sync that misses re-coded projects**

A software agency bills clients according to a code attached to each claude.ai project. Its sync refreshes only projects whose last-modified time has moved, and a project that was reassigned to another client's code kept the old one in the billing system.

The code is a project tag, available to eligible Claude Enterprise organizations. In the Compliance API, a tag change might not change the project's `updated_at`, so a sync driven by that timestamp can miss it. To follow tag changes, the sync should read the `claude_project_tags_updated` activity in the Activity Feed.

That activity lists the IDs of the tag keys that changed, and never a tag key's text or a value. The sync can treat it as a signal to call Get project details, whose `tags` object holds current values. To read a tag key's text, it gets the tag key by its ID with an Enterprise Admin API key that has the `read:project_tags` scope.